**What exactly is hashed in the `md5` value from the artifact metadata endpoint, and is it hex or base64?**

It is lowercase hexadecimal. In the response of the Claude API compliance endpoint `GET /v1/compliance/apps/artifacts/{artifact_version_id}`, the `md5` string is the MD5 digest of the artifact content after that content is encoded as UTF-8. The hash corresponds to the `content` field that the sibling `/content` endpoint returns. To check it yourself, take that `content` value, encode it as UTF-8, compute its MD5 and write the digest in lowercase hex; the result should equal the `md5` from the metadata. If your tooling prints uppercase hex, lowercase it before comparing strings.